**Both Sealed Safety Data and Transcripts seem to contain prompts. Aren't they the same thing stored twice?**

They overlap in content but differ in form. A customer-owned bucket under Enterprise Frontier Safeguards (EFS, a beta offering) can hold three categories of data, and these are the two that contain prompts and responses.

Sealed Safety Data consists of prompts, responses, and model reasoning, all encrypted in Anthropic's format. A Transcript is a readable copy of a prompt and response, meant for your team to read. When someone on your team wants to see what was asked and answered, the Transcript is the category to open. The third category, Safety Correspondence, never contains prompts or responses.